# The MCP Authorization Interest Group: An Overview

Authorization work in the Model Context Protocol (MCP) has one chartered home, the Authorization Interest Group, usually shortened to Auth IG. Its initial facilitators come from three organizations: Aaron Parecki of Okta, Darin McAdams of Amazon, and Paul Carleton of Anthropic.

Participation is open to anyone. Nobody has to apply or be approved before joining the channel, attending a call or contributing. Three kinds of participants are especially wanted: vendors of identity providers (IdPs), implementers who ship authorization support in MCP clients and servers, and operators who connect MCP to enterprise IdPs.

Discussion takes place in one Discord channel, `#auth-ig`. Each topic gets a thread there rather than a channel of its own, and a topic might be a SEP number (a SEP is a proposal that goes through MCP's SEP process), the name of a draft, or a deployment pairing. Every call has an agenda thread in the same channel that holds its agenda and notes, and a link to it is cross-posted to the modelcontextprotocol GitHub Discussions.

The group is steward of the GitHub repository `modelcontextprotocol/ext-auth`, known as ext-auth, where specifications for authorization extensions arrive by pull request. Its outputs are the drafts and demos that pass through it:

- authorization SEPs and ext-auth specifications, with the group's feedback on record
- reference implementations and conformance scenarios
- interoperability and deployment reports
- published meeting notes

Two results count as success. Proposals should reach Core Maintainer review having already absorbed cross-topic feedback, and shipped extensions should gather independent implementations that interoperate. The group gives feedback and signals support, while acceptance of a SEP or extension stays with Maintainers and Core Maintainers.